Two teams at one HR-software company serve the same employer client. The onboarding team registered the client through its Claude Platform on AWS organization. The analytics team copied the resulting ID into a service that calls the Claude API under a separate organization, and its requests were rejected although the ID was copied exactly.

The ID belongs to a user profile, a `uprof_` record that represents one end customer. Outside Microsoft Foundry, the ID check can fail when the request and the user profile come from different organizations, even when the company owns both. The response is a `400` error of type `invalid_request_error`.

The company's Anthropic account team can have one organization share its user profiles with the other. The analytics team should request that sharing, so the client keeps a single ID in the `anthropic-user-profile-id` header across both services.